**What fields do I get back per plugin from scan-plugins if I want to process the verdicts in a later step?**

Read the `scanned` output. The scan-plugins action in anthropics/claude-plugins-community exposes it as a JSON array of full verdicts, documented with this shape:

```
{name, passes, summary, violations, may_make_external_network_calls, may_download_additional_software}
```

Each verdict therefore carries the plugin's name, whether it passes the policy review, a summary and the violations. The last two fields, `may_make_external_network_calls` and `may_download_additional_software`, are the network-call and software-install flags that the step-summary table also reports.